Pulling fresh directory changes into Claude, editing a SAML or OIDC connection, and deciding whether a provider shows on the sign-in page all happen in one place under centralized management (Enterprise plans, beta). The latest directory changes come from "Resync now", available after SCIM is connected through "Set up directory sync". The SAML or OIDC connection is changed in the setup portal behind "Manage SSO", and the choice of who can sign in with the provider sits beneath it. These controls are inside each configuration on the parent console's Identity providers page at admin.claude.com, which also shows domains, sign-in status, and sync status.